The ChEMBL connector in Claude is intended for six groups. Medicinal chemists use it for structure-activity relationship (SAR) analysis, lead optimization, and finding structural analogs. Pharmacologists research mechanisms of action, polypharmacology risks, and off-target effects. Computational biologists and cheminformaticians build machine learning and QSAR models and run virtual screening. Drug discovery scientists identify validated targets and hit-to-lead starting points. Academic researchers investigate drug repurposing. Pharmaceutical project teams conduct competitive intelligence, assess target tractability, and evaluate ADMET liabilities early in development.